**Varying effort without losing the prompt cache**

Long cached conversations pose a problem when some turns need more work from Claude than others, because editing the top-level `output_config.effort` can invalidate cached content. The Claude Messages API offers another route: add a `system` message to `messages` that establishes the new level. The cache survives this kind of change. The mechanism is called per-message effort, and it can be used only with models that support it.